**First project with Claude running code against my own tools. After all the back-and-forth, where do I find the actual answer?**

Look in the `text` block of the final response. When the code execution in a programmatic tool calling workflow on the Claude API completes (the feature needs `code_execution_20260120` or later), the response holds a `code_execution_tool_result` block, then Claude's written answer, and ends with `stop_reason: "end_turn"`:

```json
{
  "content": [
    {
      "type": "code_execution_tool_result",
      "tool_use_id": "srvtoolu_abc123",
      "content": {
        "type": "code_execution_result",
        "stdout": "Top 5 customers: [...]",
        "stderr": "",
        "return_code": 0,
        "content": []
      }
    },
    {
      "type": "text",
      "text": "Customer C1 led the quarter at $45,000."
    }
  ],
  "stop_reason": "end_turn"
}
```

The nested `code_execution_result` has four fields besides its type: `stdout`, `stderr`, `return_code` and `content`. What the script printed is in `stdout`.